An application that starts a new session for each task, streams its events and responds to tool calls is making Claude API calls on every task or turn. Such calls belong in application code through the Anthropic SDK, using `sessions.create()`, `events.stream()` and `events.send()`, while the `ant` CLI is meant for more static resources. Sessions and events together are known as the data plane.